A percentage is too coarse for Mei, a graduate student feeding long simulation logs to Claude Code. She wants actual token numbers for what the conversation holds right now.

Her Claude Code status line script can print them. The status line is the bar at the bottom of Claude Code that displays a script's output, and the script receives session JSON on stdin. `context_window.total_input_tokens` and `context_window.total_output_tokens` are the token counts currently in the context window, taken from the most recent API response. The input count includes cache reads and cache writes. `context_window.current_usage` holds the token counts from the last API call, under `input_tokens`, `output_tokens`, `cache_creation_input_tokens` and `cache_read_input_tokens`.

```bash
#!/bin/bash
jq -r '.context_window |
  "in \(.total_input_tokens) out \(.total_output_tokens) cached \(.current_usage.cache_read_input_tokens // 0)"'
```